**Q: I turned on prompt caching in the Claude API, but every call seems to rewrite the whole conversation. The only dynamic thing is a little timestamp at the top of my system prompt. Could something that small be the cause?**

Yes. Size is irrelevant; position is what counts. The cache matches the request's prefix byte for byte, so anything that changes per request, such as a timestamp or a queue position, turns each request into a full cache write when it sits ahead of the stable prefix.

Anthropic tested this with a status line of just 25 tokens. At the front of the system prompt, it caused every request to write the entire conversation. Once moved to the end of the newest user turn, the cache read stayed intact.

Move your timestamp to that spot, after the last cache breakpoint.